**A one-afternoon reading plan for learning refusal fallback on Claude Platform**

This plan suits a developer who has called the Claude API before but has never handled a refused request. Fallback here means getting another model to handle the request after a refusal.

**How to read.** Every refusals and fallback example on Claude Platform pairs a sample with its result. Read the sample first, predict what happens, and then check the prediction against the result.

**First hour: the manual version.** Begin with "Retrying a refused request on another model", because all of its logic sits in the developer's code. Find its three parts:

- the check that detects the refusal,
- the resend to a second model,
- the step that keeps the conversation on the second model from then on.

**Second hour: the other three situations.** The remaining examples cover these cases:

| Example | Situation |
|---|---|
| "Streaming a response with server-side fallback" | Another model takes over during a streamed response |
| "Recovering from a rejected fallback credit retry" | The API rejects a credit token |
| "Retrying refused batch requests" | A batch's results include refusals |

**Third hour: the cookbook.** Finish with "Classifier fallback and billing for Claude Fable 5". That guide also detects a refused request and falls back to another model, and it presents a server-side option alongside an SDK-based one.

**Self-check.** Which model receives the user's next message after the retry in the first example? The second model receives it, because the conversation continues there. Where can the fallback run in the Claude Fable 5 cookbook guide? It can run on the server or in the SDK.